**We've done competitor analysis for years. If I use AI Visibility - Automations.app to compare us with rivals, I get market share estimates out of it, correct?**

That is not what the skill promises. In the AI Visibility - Automations.app plugin, listed in the Claude marketplace, competitor comparison is handled by ai-visibility-competitor-gap. Its listing says that the skill compares named competitors on the same prompt panel, that is, the same set of prompts for every competitor, and identifies evidenced gaps "without inventing market share." The output described is a set of gaps between the named competitors that the evidence supports, and the skill does not make up market share figures to go with them.